Oskar's university provides a chatbot that all nursing students already use. He would like to take the Claude Academy course AI Fluency for students, but he assumes he has to switch tools first, and he wonders whether he could skip practice and simply read the lessons.

He does not need to switch. The examples in AI Fluency for students are shown in Claude.ai, but any chatbot will work, so the one from his university is fine. As for skipping practice, learners are recommended to have access to an AI chat tool so they can try things hands-on. Oskar can keep his usual chatbot open beside the lessons and try the ideas there, or use Claude.ai if he prefers to match the examples as shown.